For a weekend demo of a board-game rules assistant, a developer started self-hosted Claude Managed Agents from the quickstart and logs in through its mock sign-in provider. Now she wants alert emails, and she isn't sure which YAML file should receive the mail server details.

With the quickstart's mock sign-in provider, the settings file is `compose.config.oidc.yaml`, so the email settings go there:

```yaml
mail:
  host: smtp.example.com
  from: cma-server@example.com
  recipients:
    - alerts@example.com
  username: mailer
console:
  url: https://cma.example.com
```

If the file already has a `console` section, she adds `url` to it, because two such sections stop the server from starting. The password goes in the environment as `CMA_MAIL__PASSWORD`, and a restart follows. These emails come from risk detection, which she turns on once email is set up.